**Q: I often hit Enter, remember something, and send Claude Code a second message right away. What happens to that follow-up?**

It depends on the timing. Claude Code 2.1.359 (January 5, 2027) changed two cases.

If your second message arrives before Claude starts thinking or replying, it restarts the turn, so both messages get one answer.

If you send it during a long shell command, the message moves that command to the background so that Claude reads your message sooner. The 2.1.359 release made this second change on Bedrock, Vertex and Foundry and with telemetry off. The first change, the restarted turn, was not limited to those providers or to that telemetry setting.